# How to Try Four Reusable Claude Code Techniques

Each of these Claude Code techniques is small enough to try on an ordinary task and to pass along to a teammate afterward.

**1. Record the project's conventions.** If the assistant keeps asking about how your project does things, run this command in Claude Code:

```
/init
```

It generates a `CLAUDE.md` file from the repository, and the assistant stops re-asking about your conventions.

**2. Ask about a whole directory.** An @-mention, which is a path written after the `@` sign, works on a directory. For example:

```
Which components in @src/components/ are missing tests?
```

A question like this can surface components that you had overlooked.

**3. Preview changes in plan mode.** Press Shift+Tab until you see "plan". In plan mode, Claude Code lays out exactly which files it intends to touch before it makes any edit. Seeing that list first is reassuring when you work on shared code.

**4. Get notified when a long task ends.** Configure a Stop hook to send a desktop notification when a long task completes. You can then start a refactor, step away, and be told when it has finished.

To match a technique to a need:

| Need | Technique |
| --- | --- |
| Fewer repeated questions about conventions | `/init` and `CLAUDE.md` |
| A question about a folder of code | @-mention the directory |
| Knowing which files will change before editing starts | Plan mode (Shift+Tab) |
| Knowing when a long task is done | Stop hook with a desktop notification |